**The source of the required Claude Approvals check**

The required **Claude Approvals** check on GitHub must have the Claude app as its source. If the setting allows **any source**, GitHub accepts a check named **Claude Approvals** from elsewhere. The Claude app's ID is `1236702`. To set the source through GitHub's API, put that ID in `integration_id` in a ruleset, or in `app_id` in a branch protection rule.